**A typo in the path or the ID**

Mistyping an endpoint path, or putting the wrong resource ID into a URL, can leave the Claude API with no matching resource to return. Those two parts of the URL, the path and any IDs, are what you should re-examine when a resource is reported missing. The API signals the condition with status 404 and the error type `not_found_error`.